**I'm generating the server cert for a Claude Platform MCP tunnel myself. Is putting my tunnel domain in the CN enough?**

No. For MCP tunnels (research preview), the server certificate's Subject Alternative Name (SAN) has to include the wildcard `*.<tunnel-domain>`. The manual Docker Compose install, the one without programmatic access, handles this with an OpenSSL extension file. With `TUNNEL_DOMAIN` exported, create it like this:

```bash
cat > data/tls.ext <<EOF
subjectAltName = DNS:${TUNNEL_DOMAIN},DNS:*.${TUNNEL_DOMAIN}
authorityKeyIdentifier = keyid,issuer
extendedKeyUsage = serverAuth
EOF
```

The first line lists both the bare domain and the wildcard. The other two add an authority key identifier and mark the certificate for server authentication. Pass `-extfile data/tls.ext` to `openssl x509` when your CA signs the certificate.